**Card details and the Claude chat**

Payment stays out of the conversation when a traveller books a flight or hotel with this plugin: it takes place on the website letsfg.co. According to the plugin's maker, the card details are visible neither to Claude nor to the company itself. The plugin is LetsFG, and these claims appear among the money terms of its Claude marketplace listing.